An MBA student working through a valuation exercise has a value for the whole business based on similar companies, but the stock trades per share, and she cannot yet compare the two numbers. The comparable-companies step of Task 3 in the initiating-coverage skill, part of Anthropic's anthropics/financial-services repository, shows the bridge.

It starts from the enterprise value (EV) implied by the median peer multiple. Net debt, meaning debt minus cash, is subtracted to reach implied equity value. Dividing that by shares outstanding yields the implied price per share. The workflow's illustrative numbers are these:

```
Implied EV (Median)        $7,590M
- Net Debt                 ($450M)
= Implied Equity Value     $7,140M

Shares Outstanding         100M
Implied Price/Share        $71.40
```

The $71.40 result appears as the $71 base value for trading comps in the example's later valuation summary table.